**Q: I assume the options tools in the CoinDesk connector for Claude mirror the futures ones exactly, nine for nine. Correct?**

No. The CoinDesk Data & Indices Connector lists nine futures tools but six options tools in the Claude marketplace. The six for options are:

- `fetch_options_instruments`
- `fetch_options_tick`
- `fetch_options_ohlcv`
- `fetch_options_oi_tick`
- `fetch_options_oi_ohlcv`
- `fetch_options_orderbook`

Each of these has a futures tool with the same ending. Three futures tools have no options equivalent in the list: `fetch_futures_fr_tick`, `fetch_futures_fr_ohlcv` and `fetch_futures_trades`. That accounts for the gap between nine and six.